**Migration notes: adding tools to a streaming Go client for the Claude API**

A Go service that already streams plain responses through `client.Messages.NewStreaming` can move to the Go SDK's streaming tool runner when it needs tools. The runner is a beta feature. It builds each message from the stream and runs the tool calls in that message on the program's behalf. Four parts of the code change.

*Construction.* The entry point becomes `client.Beta.Messages.NewToolRunnerStreaming`. Its first argument, `tools`, is a `[]anthropic.BetaTool`. Its second is an `anthropic.BetaToolRunnerParams` that wraps the request, now a `BetaMessageNewParams`, and carries `MaxIterations`.

*Iteration.* Two nested `range` loops replace the single `for stream.Next()` loop. The outer one ranges over `runner.AllStreaming(ctx)` and yields `events` with an `err`. The inner one ranges over `events` and yields each `event` with another `err`. Both errors are checked where they appear.

*Printing.* The type switches that the plain stream uses to reach its text can go. `event.Delta.Text` is empty for every event other than a text delta, so printing it unconditionally outputs only the text.

*The result.* When the outer loop has finished, `runner.LastMessage()` returns the last message.

```go
runner := client.Beta.Messages.NewToolRunnerStreaming(tools, anthropic.BetaToolRunnerParams{
    BetaMessageNewParams: params,
    MaxIterations:        5,
})
for events, err := range runner.AllStreaming(ctx) {
    if err != nil {
        log.Fatal(err)
    }
    for event, err := range events {
        if err != nil {
            log.Fatal(err)
        }
        fmt.Print(event.Delta.Text)
    }
}
message := runner.LastMessage()
```